The artifact list in a Claude data export gives a link to each artifact. It can also carry details such as title, description, type, dates, view counts, and how many people each artifact is shared with. The artifacts' text, files, comments, and earlier versions are left out, as are files uploaded to artifacts. This change is rolling out, so a user it hasn't reached yet may still find artifacts' contents in their export.